A clinic scheduler asks for a new column in an old staffing workbook, and the check afterwards flags a broken cell that may have been broken for years. Anthropic's xlsx skill, in the anthropics/skills repository, requires zero formula errors: Claude is never to ship while `recalc.py`, the skill's recalculation script, reports `errors_found`. Assuming the fault is old is not enough, because an error Claude introduced looks exactly like one it inherited. The skill asks for proof: load the original file with `data_only=True`, which reads stored values, and look at that cell. There is one exception to the zero-error rule. A sound formula that depends on a `not_computed` formula, one LibreOffice cannot evaluate, also reports `#NAME?`, and the skill says to leave it and tell the user.